**I've inherited several messy Google Sheets that really should be a single file. Is that something Autosheet could sort out?**

Both parts of that job appear among the everyday tasks of Autosheet, the Google Sheets agent plugin for Claude. It can clean up and restructure data into organized rows, columns and sheets, which covers the mess. It can also consolidate multiple spreadsheets into one, which covers the merge. You would describe the outcome you want to Claude in plain language and point it to the spreadsheets, using their Google Sheets URL or ID. Autosheet works with any spreadsheet that you can edit, once you have granted access through OAuth.